Lucia, a copywriter at a marketing agency, loses her train of thought each time she leaves her draft to check what is due or to record an hour of work in another browser tab. The Productive connector on the Claude marketplace addresses this. According to its listing, the connector gives Claude secure access to a user's Productive workspace so the user can get answers and get work done without switching tabs. The listing's examples match Lucia's day closely: asking about open tasks, logging time against a project, checking where a budget stands, or drafting a page. Once she has connected her Productive account, she can type a request such as "What tasks do I have open?" in the Claude conversation she already has in front of her.